Priya, a product designer who also writes front-end code, has several tools connected on claude.ai. In Claude Code she wants to lose just one of them, a connector she never uses while coding, and keep the rest. Turning everything off with `disableClaudeAiConnectors` would be too broad.

Claude Code offers two narrower controls for the claude.ai connectors it fetches itself, which it does in terminal, VS Code, JetBrains and Agent SDK sessions. Adding a connector to the `deniedMcpServers` list blocks that individual connector. Alternatively, running `/mcp` in a session lets her toggle any fetched connector on or off:

```
/mcp
```

The `/mcp` toggle applies to the current project only, so a connector switched off in one repository is unaffected in her other projects. That suits a tool she wants gone here but present elsewhere.